**What model and limits does the Python orchestration mode example ship with?**

*I'm adapting Anthropic's multiagent fan-out example for the Claude API and want its baseline numbers before tuning anything.*

The example is one Python file using the `anthropic` SDK, and it pairs `claude-opus-5-6` with `xhigh` effort. On a normal run the main loop gets up to 30 turns and each subagent up to 15. Requests time out at 600 seconds, bash at 60 seconds, and the tool result limit is 8000 characters.

```python
MODEL = "claude-opus-5-6"
EFFORT = "xhigh"

REQUEST_TIMEOUT_SECONDS = 600
BASH_TIMEOUT_SECONDS = 60
TOOL_RESULT_MAX_CHARS = 8000
DOC_TEST_MODE = bool(os.environ.get("DOC_TEST_MODE"))
MAX_SUBAGENT_TURNS = 1 if DOC_TEST_MODE else 15
MAX_MAIN_TURNS = 1 if DOC_TEST_MODE else 30
```

The turn limits drop to 1 only when the `DOC_TEST_MODE` environment variable, meant for automated validation, is set.